`enum` and `required` are two JSON Schema keywords with recommended uses in a Claude API tool's `input_schema`. Use `enum` for a parameter that has a fixed set of values. List only the truly required parameters in `required`, and make the others optional with defaults. In this schema, `unit` accepts two values and is optional, while `location` is mandatory:

```json
"input_schema": {
  "type": "object",
  "properties": {
    "location": {"type": "string", "description": "City and state, e.g., San Francisco, CA"},
    "unit": {"type": "string", "enum": ["celsius", "fahrenheit"], "description": "Temperature unit"}
  },
  "required": ["location"]
}
```